**Label values that stop the Claude apps gateway from starting**

An unquoted `42`, a bare `true` or `false`, a value with a space such as `prod east`, or one containing a comma, semicolon, equals sign, backslash, double quote, or percent sign will each keep the Claude apps gateway from starting when used as a telemetry label value. Characters outside printable ASCII have the same effect. The startup error points to the label at fault. These checks apply to the fixed OpenTelemetry labels listed under `telemetry.resource_attributes` in `gateway.yaml`.

```yaml
telemetry:
  resource_attributes:
    service.instance.id: "42"
```